**Spend limits, cost reports and billing in the Anthropic Go SDK**

Over about a month in late 2026, the Anthropic Go SDK (`anthropic-sdk-go`) gained features for three money-related jobs: reading limits, reporting what was spent, and recognizing billing refusals.

Limits came first. Version 1.82.0 (2026-10-15) returned a Console organization's usage-tier spend cap as a spend limit. That entry is read-only, so a program can display it but cannot edit it. The same release added the `speed` parameter and `usage.speed` to Messages. Version 2.0.0 (2026-10-21) then extended the list of spend limits with a `workspace_id` filter and the `usage_tier` scope type. Adopting those two additions means accepting a major upgrade, because 2.0.0 also introduced support for API version 2026-10-21, which was flagged as a breaking change.

Reporting changed next. Version 2.2.0 (2026-10-23) added usage and cost reports by dimension and marked the older reports as legacy, so new reporting code should start from the reports by dimension. Version 2.8.0 (2026-11-09) made it possible to filter and group the usage and cost reports by parent organization.

Billing followed in 2.11.0 (2026-11-17). That release added support for the `billing_policy` request parameter, in beta only. It also added error codes: `contract_spend_limit_reached` on messages, `user_profile_billing_not_authorized`, and a set of codes for linked billing refusals. Separately from billing, 2.11.0 added webhook events for the failure and recovery of an external key.